Adwoa Sithebe runs data engineering for a logistics firm, and her team's analytics tables have grown slow and messy. She wants some guidance on how the tables should be laid out, how queries should be written and how data should be loaded, and she wants to know which fixes matter most before she spends a sprint on them. In Claude's plugin marketplace she finds ClickHouse Best Practices, a plugin aimed at the ClickHouse database her team uses. Its listing describes it as "28 best practice rules for ClickHouse schema design, query optimization, and data ingestion — prioritized by impact." The three areas match her three problems, and the ordering by impact tells her where to start. To use it, she adds the plugin to Claude with the Add to Claude button on its marketplace page.